To tell which skills in Claude Code arrived from a claude.ai account, a user can look at the Skills list and read the label on each entry. Skills that came over through account syncing are marked "claude.ai sync". That syncing carries skills and plugins enabled on claude.ai into terminal sessions of Claude Code, provided the session is signed in with the same account.